Project tag values are case-sensitive in filters sent to Claude Platform's Usage and Cost Analytics API (reports by project and project tag, beta header `analytics-usage-cost-2026-08-24`). A filter for `finance` therefore does not match a stored value of `Finance`, and the report can return no rows. The tag key matters too: a value placed on a tag key that the organization hasn't created matches nothing. Compare both the value's case and the key whenever a filtered report has no rows.